A newer maintainer on the Model Context Protocol (MCP) project is puzzled. So many people contribute, yet only a very small group can put forward changes to how the project is run. He asks a veteran why the door is so narrow.

The veteran points to SEP-2085 (created 2025-12-05, Final), whose amendment process balances stability with adaptability. Only Lead Maintainers may propose governance amendments. The aim is to prevent governance churn from frequent proposals while letting those with the deepest investment in the project drive changes that are needed.

Proposing is not the same as deciding, though. An amendment needs approval from two-thirds of all Core Maintainers, which ensures broad support from the people actively governing the project. Lead Maintainers initiate and Core Maintainers approve. SEP-2085 preserves this design as accepted and does not reflect later changes.